Which credential lets a single-job container fetch an agent's saved notes? A catering company's developer asks this while packaging a quote-writing agent, and is about to copy in the key that covers the whole deployment. For Claude Managed Agents self-hosted environments, the answer is narrower. `EnvironmentWorker`, the SDK worker that executes tools on the company's machines, downloads a session's memory stores using the work item's per-session `secret`. Its `handle_item()` method picks that value up from `ANTHROPIC_WORK_SECRET`. Code can also pass it explicitly, as `work_secret=` in Python, `workSecret` in TypeScript or `WorkSecret` in Go. `ANTHROPIC_ENVIRONMENT_KEY` stays out of the container, since it gives access to every session in the environment. Running on the secret alone needs Python SDK 1.5.0, TypeScript SDK 0.125.0 or Go SDK 1.72.0 or later. The secret goes only into the sandbox serving that session and is never logged.